Hannah's weekly docs audit once ran out of turns, yet her wrapper swallowed the error and went on to print a cheerful "done". She wants a failed pass to leave a searchable trace and then halt.

The Claude Cookbook's scheduled repository reviewer, built on the Claude Agent SDK for Python, has a pattern for this. Each review run catches `ResultError`, the exception raised when a run exceeds `max_turns` or `max_budget_usd`, around its call to `run_review`, the async function that performs one pass. It prints one `REVIEW-CYCLE-INCOMPLETE` line and re-raises. In minimal form:

```python
try:
    outcome = await run_review(
        repo=repo, label=label, prompt=prompt, schema=schema, max_turns=max_turns
    )
except ResultError:
    print("REVIEW-CYCLE-INCOMPLETE")
    raise
```

Re-raising stops the run instead of letting it continue to a success line. The one exception is the notebook's deliberately induced failure, which catches without re-raising. Failures with no terminal result, such as a killed CLI process, escape this catch and print no such line.